Job seekers using an interview-rehearsal site keep quitting after the third question. The site reads questions from a fixed list and replies "Thanks, next question" whatever the candidate says, which feels nothing like facing a hiring manager.

Claude fits this kind of product. Its responses are engaging, which suits applications that depend on rich, human-like interactions, and a mock interview is one of them. The developer can call a current model through the Claude API, for example Claude Sonnet 5.6 (`claude-sonnet-5-6`), described as the best combination of speed and intelligence, and prompt it to play the interviewer and respond to each answer.

If the interviewer's turns come out longer than a rehearsal needs, prompt engineering is the remedy: the prompt tells Claude Sonnet 5.6 how long each turn should be. A line such as "React briefly to the answer, then ask one follow-up question" gives that guidance.